Last Friday, a coffee roaster's developer disabled the credential of a worker machine that the warehouse had sold. On Monday she restored Wednesday's backup of self-hosted Claude Managed Agents and assumed that the credential was still dead.

It isn't. Workers authenticate with environment keys, and a restore returns those keys to their state in the backup, so a key revoked after the backup works again. She must revoke it a second time. Connected to the restored server, she runs `cma-server-admin` from the old archive's top directory:

```bash
echo "$ANTHROPIC_API_KEY" | ./cma-server-admin revoke-key \
  -base-url http://127.0.0.1:8400 -env env_01595EKxaaTTGwwY3kyXdtbs \
  -key-id etok_01AbCdEfGhIjKlMnOpQrStUv -key-file -
```

Her environment's `env_...` ID goes in `-env`, and the key's `etok_...` ID goes in `-key-id`. The API key arrives through the pipe with `-key-file -`. Every key revoked since Wednesday needs the same treatment.